**Q: What will the Legal Builder Hub cold-start interview ask about my practice? I'd like to think through answers beforehand.**

The practice profile rests on five questions, which come after the opening questions about your role, connected integrations, allowlist and freshness reminders:

1. **Practice area:** in-house or firm, and commercial, privacy, product, employment, litigation, M&A or something else.
2. **Industry:** tech, healthcare, finance, other, or it doesn't matter.
3. **Team size:** solo, a small team of 2-5, or a large legal department.
4. **What you do most:** contract review, compliance, launch reviews, deal support or brief writing, for example.
5. **Tooling comfort:** builder, tinkerer or just-make-it-work.

The resulting profile is then matched to registry skills to recommend a starter pack of skills to install first.